**Project plan: putting a second AWS KMS key into use on Claude Platform**

*Goal.* The analytics team wants its Claude Platform traffic under a new customer-managed encryption key (CMEK), meaning a key that we hold in AWS KMS. Its current workspace already has an older key.

*Constraint.* Swapping keys in place isn't possible, because the key on a workspace can't be replaced. An attempt on the current workspace would end with "This workspace already has a different external key attached." The new key therefore gets a new workspace.

*Steps.*

1. Create the new workspace.
2. Confirm that it retains data. Our organization uses legacy zero data retention (Legacy ZDR), so a workspace that doesn't retain data would refuse the key with "CMEK keys can only be attached to workspaces in this organization that have inference data retention enabled." Select **Standard data retention** before attaching.
3. If the key policy has a `compartment_uuid` condition, list the new workspace's compartment ID in it.
4. Click **Verify** in the Claude Console, then attach the key.

*Logging.* Verifying and attaching each trigger Anthropic's check of the key, and every check leaves four expected access-denied errors in AWS CloudTrail. The security team's filter for those errors includes the key's ARN, so it needs an entry for the new key. An event is filtered out only when all three lines hold:

```text
resources.ARN = arn:aws:kms:<REGION>:<AWS_ACCOUNT_ID>:key/<KEY_ID>
userIdentity.accountId = 915198916910
requestParameters.encryptionContext.associatedData = Y21lay12YWxpZGF0aW9u
```

*Done when.* The new workspace has the new key attached, and the filter names that key's ARN.